**Multi-cloud app: where does refusal retry work?**

*Terse infrastructure developer:* We use Claude through AWS, Google and Microsoft. Retrying a refused request on another model: supported where, at what status?

*Answer:* It is stable on all seven of these platforms:

- Claude API
- Amazon Bedrock
- Amazon Bedrock (bedrock-runtime)
- Claude Platform on AWS
- Claude Models on Google Cloud (Anthropic managed)
- Claude Models on Google Cloud (Google managed)
- Microsoft Foundry

That covers your three clouds: three options on the AWS side, both the Anthropic managed and Google managed versions on Google Cloud, and Microsoft Foundry. The pattern consists of detecting a declined request by its `stop_reason: "refusal"`, sending the request to a second Claude model, and keeping the conversation on the model that answered.